**Do scheduled deployments need a beta header?**

*Terse question: Claude Managed Agents scheduled deployments. Header needed? Do I add it myself?*

They require the `managed-agents-2026-04-01` beta header. Whether you add it by hand depends on how you call the API. The SDK sets it automatically for calls under `client.beta.deployments.*` and `client.beta.deployment_runs.*`, so a Python call such as `client.beta.deployments.create` needs no extra header code. With raw HTTP, for example curl, you send it yourself:

```
anthropic-beta: managed-agents-2026-04-01
```

A scheduled deployment, for reference, is the Managed Agents object that runs an agent on a cron schedule and creates a session at each firing.